**Q: I'm building my own worker setup for self-hosted Claude Managed Agents. Is it fine to reuse one sandbox for several sessions and leave the environment key in it?**

Avoid both. An environment key can read events and post tool results in every session in its environment. Code that an agent runs can call the server with any credential its sandbox holds, and roles don't stop it, since they limit only requests made with a caller's own token. Agent code that finds the key could read other sessions' events and post tool results into them.

Run each session in a sandbox of its own, and keep the environment key out of that sandbox. The getting-started stack and the Kubernetes deployment stack both do this.